# Questions and answers: where the floor schematic gets its inputs

These questions concern the floor schematic drawn by the `daily-production-report` skill in the Claude for Manufacturing plugin. The plant profile is the record of a plant's setup, held at `profile_path`.

**Where is the floor layout kept?**
It is a section of the profile headed `### Floor layout - <site>`. Each run looks for it after `plant_setup.py find` has brought in the plant setup page.

**What if the layout has no `Layout version` line?**
It is read as version 1, with the defaults in the layout contract.

**What if there is no layout at all?**
The schematic is skipped with a one-line statement, and the rest of the report carries on.

**Can an unattended run update the layout?**
No. An unattended run never writes.

**Where do the colour cutoffs come from?**
They come from the profile's `OEE thresholds` line (OEE is overall equipment effectiveness), in the form "good at or above X%, poor below Y%". A missing line or a placeholder brings in the defaults, and the legend then prints once: "Colours use default thresholds (75% / 60%), not confirmed for this plant." The active cutoffs are printed in the legend either way.

**Can a report run adjust a threshold?**
It cannot. Changing one needs the profile's two-turn approval via the `onboarding` skill.

**How current are the numbers?**
They reflect the last export. The schematic sits under the freshness banner and states: "State as of the last export, [timestamp]. Not live." A missing export becomes the banner's first row, and machines show "no data" rather than the previous day's figures.

**What happens to an asset added after confirmation?**
If it is on neither mismatch list, it goes under "Not on the floor plan" as "new since the layout was confirmed", and the skill does not place it.